Ken pasted his self-hosted git server's web address into Claude Code to register a plugin catalog, and it was treated as a link to a single file instead of a repository to clone.

`claude plugin marketplace add` picks the marketplace source type, which says where `marketplace.json` comes from, by the shape of the string. It builds a `git` source from a `user@host:path` URL, or from an `http://` or `https://` URL that ends in `.git`, contains `/_git/`, or names a github.com or gitlab.com repository. Appending `#ref` pins a ref. An `http://` or `https://` URL that matches none of the git forms becomes a `url` source, a direct link to a `marketplace.json` file.

```bash
claude plugin marketplace add https://git.example.com/team/plugins.git#stable
```

With a `url` source, Claude Code downloads only that one file, so the marketplace's plugins can't use relative-path sources.